Before a hackathon, two students building a campus-housing finder wanted to see working code that connects Claude to a real browser. One of them writes TypeScript and the other writes Python, and blog posts had left both unsure what such glue code looks like.

Anthropic publishes an example that serves both languages at `github.com/anthropics/claude-quickstarts/tree/main/browser-toolset`. It is a minimal Python and TypeScript driver for the SDK's browser toolset, the beta class in the Python and TypeScript SDKs that runs the loop for the browser use tool. A driver is the part that operates the browser, and this one controls Chromium through the Chrome DevTools Protocol. The example is not production code. The students can read it to learn the structure, and if the finder becomes a real service they can write their own driver or start from a partner's.